The head of a design studio is not a database person. She has heard that staff run various AI agents on their work machines, and she would like a straight answer without learning a query language first.

With the Origin plugin from the Claude marketplace, she can put her questions to Claude in plain English. Origin's listing names four kinds of question it supports: which AI agents are running, who is using them, which prompts are being issued, and what files the agents are touching. So she could type "Which agents are running on our machines, and who is using them?" and follow up with "What files are they touching?" According to the listing, Origin Analytics connects Claude to the organization's live endpoint telemetry, the data coming from its devices, and the answers come from that data.